**How the sector command chooses its industry**

The sector command in the equity-research plugin of Anthropic's GitHub repository anthropics/financial-services is a slash command for creating a sector overview report, and it handles its argument in one of two ways. When the user supplies a sector, the command tells Claude to use that sector. When the user supplies none, it tells Claude to ask which industry the report should cover. The wording in `commands/sector.md` is:

```
If a sector is provided, use it. Otherwise ask the user which industry to cover.
```